The secretary of a community allotment society has a membership application saved as a PDF. Members print it, fill it in and hand it back, and he would rather they completed it on the web.

He does not need to describe the form from nothing. The Paperform plugin for Claude includes a skill called document-to-form, which turns existing material into an online Paperform form. It accepts three kinds of input: an uploaded PDF, a document, or pasted text.

The plugin's listing gives "turn this PDF into a form" and "make this paper form online" as requests the skill is meant for. So he uploads the application and asks in those words. If he had only the wording of the questions and no file, pasting the text would also be a supported input.